**Two Workload Identity Federation rules, two lifetimes: the one from the Claude Console wizard says 600 seconds, and the one my script created says 3,600. Nobody chose either number. Why the mismatch?**

The two paths start from different values. The **Connect workload** wizard fills in `token_lifetime_seconds=600` for you, together with `oauth_scope=workspace:developer`, the scope that grants the same access as a workspace API key. You can change both fields in the wizard if your workload needs another scope or lifetime. An API request that leaves out `token_lifetime_seconds` gets the API default of 3,600 seconds. To make the rules agree, set the field explicitly; a federation rule accepts values from 60 to 86,400.